**Lab session: a script that logs an estimate and then summarizes with caching (Claude API, TypeScript)**

This lab uses `@anthropic-ai/sdk` and `claude-opus-5-6`. You need a long text, such as 50KB of meeting minutes, loaded into `largeDocumentText`. The script will be run several times against the same text.

**Part 1: log the estimate.** Count the tokens of the planned request and print the estimated input cost in dollars:

```typescript
import Anthropic from "@anthropic-ai/sdk";

const client = new Anthropic();

const countResponse = await client.messages.countTokens({
  model: "claude-opus-5-6",
  messages: [{ role: "user", content: "Summarize the key points" }],
  system: largeDocumentText,
});

const estimatedInputCost = countResponse.input_tokens * 0.000004; // $4/1M tokens
console.log(`Estimated input cost: $${estimatedInputCost.toFixed(4)}`);
```

Look at the template literal in the last line. The first `$` is the printed dollar sign, `${...}` inserts the value, and `toFixed(4)` rounds it to four decimal places. The figure covers input only.

**Part 2: summarize with caching.** Because the minutes are resent on every run, prompt caching is the fitting optimization. Place the minutes in `system`, keep the instruction in `messages`, and set `cache_control` on the request:

```typescript
const response = await client.messages.create({
  model: "claude-opus-5-6",
  max_tokens: 16000,
  cache_control: { type: "ephemeral" },
  system: largeDocumentText,
  messages: [{ role: "user", content: "Summarize the key points" }],
});
```

**Check your understanding.** *Which mode of caching does Part 2 use?* Automatic caching, the simplest kind, because `cache_control` is a top-level field of the `client.messages.create` call. *What gets cached?* The API caches the request's last cacheable block.